Keeping up with the cryptocurrency market through Claude can involve three kinds of information: the latest crypto news, the narratives that are trending, and the macro events that are coming up. One plugin in the Claude marketplace lists all three as things it provides to keep users informed. That plugin is CoinMarketCap, whose listing refers to its set of tools as CoinMarketCap MCP.